# 403 error codes of Create Bundle Domain

Create Bundle Domain, the beta Claude API endpoint that adds an allow or block network rule to a Claude Tag Bundle, has five error codes with HTTP status 403. Each is delivered as the value of `error.details.error_code`:

- `api_key_scope_missing`
- `claude_tag_writes_not_enabled`
- `compliance_configuration_restricted`
- `organization_level_scoped_api_key_required`
- `remote_sessions_not_enabled`

The general HTTP errors of the Claude API can also be returned by this endpoint.